The `ncr-writeup` skill in Claude for Manufacturing keeps a Quality Register, a page listing nonconformance reports (NCRs), with each row keyed `<site>_<ncr_ref>`. Writing up the same NCR twice makes the second run overwrite the row by that key, and the 8D fields already on the row, which `root-cause-capa` wrote, are kept. Asked to close an NCR that has no row, the skill says it is not in the register and closes nothing. The register only knows NCRs that were run through this plugin.